**Test plan for a hand-written Claude Managed Agents HTTP client**

This plan covers a small REST client for Claude Managed Agents (beta). Each test records the outgoing request and compares its method and path with the expected values. Every request should also carry `anthropic-version`, an API key and `anthropic-beta: managed-agents-2026-04-01`. A thread, in these tests, is the event stream of one subagent in a multiagent session.

**Test 1: thread methods.** The client implements five thread operations. Assert `GET` for ListThreads, GetThread, ListThreadEvents and StreamThreadEvents. Assert `POST /v1/sessions/{session_id}/threads/{thread_id}/archive` for ArchiveThread.

**Test 2: the stream path.** StreamThreadEvents delivers one thread over SSE (server-sent events). Assert this path:

```
GET /v1/sessions/{session_id}/threads/{thread_id}/stream
```

Fail the test if `events` appears in it. The mistake is easy to make because the official SDK methods do contain that word: `client.beta.sessions.threads.events.stream` in Python and TypeScript, and `client.Beta.Sessions.Threads.Events.StreamEvents` in Go.

**Test 3: pagination.** Two thread endpoints are paginated. ListThreads (`GET /v1/sessions/{session_id}/threads`) pages through a session's threads, and ListThreadEvents (`GET /v1/sessions/{session_id}/threads/{thread_id}/events`) pages through the past events of one thread. Assert that the client does not treat the first page as the full result.

**Test 4: update methods.** Updating a session resource or an environment is a `POST` to the item's own path:

```
POST /v1/sessions/{session_id}/resources/{resource_id}   # UpdateResource
POST /v1/environments/{environment_id}                   # UpdateEnvironment
```

Assert that the item ID is present in each path, since a `POST` to the collection path would be AddResource or CreateEnvironment instead.